Scrolling up and down the Data retention page in the Claude Console, the sole backend developer of a hotel concierge chatbot can't find anywhere to work with the company's own keys. A colleague told him they were on this page, and he is about to give up and write to support.

He is looking for the **Encryption keys** section, which is part of customer-managed encryption keys (CMEK) on Claude Platform. When it isn't visible, the first thing to check is the dropdown menu at the top of the Data retention page. Open that menu and select **Organization**.

Should the section stay hidden with **Organization** selected, the cause lies elsewhere: his role doesn't include it, or CMEK isn't turned on for the organization.